**Q: I've been recommending the community marketplace to teammates as the place to get Claude Code plugins. Is that still good advice?**

It's out of date. The community marketplace, named `claude-community` and hosted in the `anthropics/claude-plugins-community` GitHub repository, is deprecated, and plugins you installed from it may stop loading.

To keep a plugin you rely on, move to another copy. If you sign in to Claude Code with a claude.ai account, switch to the plugin's copy on claude.ai. If you sign in another way, or the plugin isn't on claude.ai or doesn't sync, look for it in the official `claude-plugins-official` marketplace or its author's marketplace. Either way, disable the `claude-community` copy afterward.